**`Blocked by enterprise managed policy`**

`Blocked by enterprise managed policy` can appear as an `errors` value in the `McpSetServersResult` that the TypeScript Agent SDK's `setMcpServers()` returns. Like any value starting with `Blocked by enterprise`, it signals that policy refused the MCP server, not that the connection failed. The server is still listed in `added`, and `mcpServerStatus()` has a `failed` row for it. Ask an administrator which policy blocks the server.